Moving an `ant` script from a developer's laptop into a container or a CI job changes which authentication method fits. On the laptop, the interactive `ant auth login` flow against the Claude Console is appropriate. CI, servers and containers need to authenticate to the Claude API non-interactively, and the option that Claude Platform provides for them is Workload Identity Federation (WIF).